There is no self-service way to unlink an AWS account from an Anthropic organization after the two are joined during an Enterprise Frontier Safeguards (EFS) platform application. For a company that will serve Claude to end customers through Amazon Bedrock, the right organization is the one meant to hold the user profiles that identify those customers to Anthropic. Signed in there, the company links the account, submits its platform application and accepts the EFS terms for customer use. All of this happens in the Verification Portal.